**Updates fail, new sessions fail, existing sessions are untouched**

Two things can go wrong together for one Claude Managed Agents (beta) agent: it rejects an update, and a new session on it is refused, while sessions created earlier see no change. One edit addresses the cause. Send an update whose `tools` list (`Tools` in C# and Go) either renames or drops the offending entry, since an update is accepted only when that name is absent from the list it sends. The entry to look for is a custom tool whose name begins with `ant__`.